An on-call engineer at a travel booking company wonders whether Anthropic is still able to fetch the signing keys of a token issuer that his team connected to the Claude API. The object that speaks to this is `FederationIssuerPollStatus`, which reports the status of automatic JWKS polling for a federation issuer. The JWKS endpoint is where the issuer's signing keys are fetched from.

Anthropic performs this fetch periodically and in the background. The fields of `FederationIssuerPollStatus` summarize the most recent fetches, and their purpose is to let someone monitor the health of the JWKS endpoint. The object belongs to the Federation Issuers part of the Claude API, under `/v1/organizations/federation_issuers`, whose endpoints require an OAuth access token with the `org:admin` scope and do not accept Admin API keys.